**`tool_reference` blocks and the one condition for expansion**

`tool_reference` blocks point to tools that Claude discovered with the tool search tool, on Claude 4.5 and later models. One looks like this:

```json
{ "type": "tool_reference", "tool_name": "get_weather" }
```

Before Claude is shown such a block, the Claude API automatically replaces the pointer with the tool's full definition. Developers never perform this step. Their part is a single condition: the `tools` parameter has to include the definition of every tool that matches.